**Q: I assumed automated grading meant near-exact string matching. In the Claude Cookbook RAG guide's end-to-end evaluation, does my pipeline's answer fail if it's phrased differently from the reference or says more?**

No, the grading is about substance. The Retrieval Augmented Generation (RAG) guide, published July 2, 2024, has a judge model compare the pipeline's Generated Answer with a reference Correct Answer. The judge marks it correct when the substance matches, nothing contradicts the reference, and no critical information is missing.

Different wording doesn't make an answer wrong, and neither does extra detail that is consistent with the Correct Answer. In the recorded run, Claude 3.5 Sonnet as judge passed an answer about prompt engineering versus fine-tuning that restated both reference points in slightly different words.